**`organization_not_enrolled_in_beta` on Sign Out User**

`organization_not_enrolled_in_beta` is the `error_code` that the Claude API's Sign Out User endpoint (`POST /v1/organizations/users/{user_id}/sign_out`) returns, with HTTP status `400`, when the beta it requires is not enabled for the organization. The error message names the beta value, which for this endpoint is `admin-user-sign-out-2026-10-08`. Sign-out is in beta for Claude Enterprise organizations.